**Q: My manager asks why the Claude Fable 5.2 migration ticket is still open when the code changes are merged. What's left?**

Three tuning tasks remain after moving from Claude Fable 5:

1. **Repeat the effort sweep.** Run your own evals across effort levels on Claude Fable 5.2, which supports all five and defaults to `high`.
2. **Re-baseline cost and latency.** Measure both again. Prices changed to $8 USD input and $40 USD output per million tokens, from $10 and $50.
3. **Review carried-over instructions.** Check system prompts, skills and other instructions that were designed for earlier models.

The breaking changes announce themselves mostly through 400 errors. These three tasks depend on your own measurements and review.